Housekeeping schedules at a seaside hotel live on an MCP server inside the hotel's own network. The developer's new room-readiness agent can't see its tools. After she sorts out the connection, the MCP server answers with `401`.

Self-hosted Claude Managed Agents continues a session without the tools of an MCP server that it can't reach, and two details of reconnecting apply here. For an MCP server inside your network, check that your Managed Agents server is allowed to reach a private address. Then send the session a message, since most failed connections are retried on each turn.

If the tools are still missing, start a new session, because some failures are never retried. After a `401` error, give that new session a vault that holds the MCP server's credential.